`api/main.py` and `api/merchant.py` carry parts specific to the retail example in Anthropic's anthropics/commerce-agents repository. In `api/main.py` are the storefront's file-backed memory store, kept at `data/.memory-store.json`, the product-detail enrichment, and the add-to-cart button route. The file `api/merchant.py` supplies the KPI trends and insight cards shown in the merchant portal's overview.